**Adaptive thinking as the leading cause of absent thinking blocks**

Adaptive thinking lets Claude go without thinking on requests that it can answer directly. On the Claude models that use it, a Claude API response to such a request has no thinking block. Among the causes of a missing block, this one ranks as the most likely, ahead of a model that keeps thinking off by default, a forced tool call and a setting changed during a tool loop. No effort level guarantees a block.